A warehouse supervisor builds small tools for her crew. She would prefer to talk through an idea aloud and point at what looks wrong on screen, and she would like apps for phones as well.

Emergent, which builds autonomous coding agents with Claude, had plans in each of these areas at the time of Anthropic's case study. In the near term, it was developing mobile and desktop application capabilities. Its medium-term projects included voice coding, where users describe applications verbally while Emergent builds them in real time. They also included screen sharing that lets users point at problems for the agent to fix. The case study presents all of these as work ahead, so the supervisor should read them as Emergent's roadmap at that time.